A snow-removal contractor is designing an agent that dispatches plow crews, and the operations manager wants to say yes or no to each dispatch. The developer's first idea is a prompt line telling the agent to ask nicely before acting.

Claude Managed Agents, available in beta on Amazon Bedrock, has a setting for this: the permission policy. With the policy below, each call waits for approval.

```json
{"type": "always_ask"}
```

Since the agent is new, the policy belongs in the request that creates it, in two places. One is the toolset's `default_config.permission_policy` (Java, PHP: `defaultConfig.permissionPolicy`; C#, Go: `DefaultConfig.PermissionPolicy`). The other is each per-tool entry in `configs` (C#, Go: `Configs`) that names some other policy, because an entry overrides its toolset. The contractor's client must answer the confirmation requests: a waiting call holds the session with no time limit until the client responds or interrupts it.